**Seeing the pages of a large, short PDF at the first read**

A PDF bigger than 20 MB but no longer than 10 pages can have its pages seen by Claude the first time it is read, with its text supplied too. That behavior came with the January 5, 2027 release, Claude Code 2.1.359. It was limited to setups where an organization supplies its own model provider or server, and the app that gained it was Claude Desktop, its chats included.